The deployment checklist for a museum's exhibit-cataloguing agent has one line nobody can fill in: which secret lets the machine in their rack pick up jobs. An older internal note lists `ANTHROPIC_ENVIRONMENT_KEY`, but the museum now uses Claude Managed Agents (beta) through Claude Models on Google Cloud (Anthropic managed).

That variable holds the environment service key, which authorizes a self-hosted worker to poll its environment's work queue and submit results back to sessions. It is not how a worker signs in on a cloud platform. When Managed Agents is used through a cloud platform, whether Google Cloud or Claude Platform on AWS (also beta), the worker authenticates with that platform's own credentials instead.

The developer strikes the key from the checklist and sets up Google Cloud credentials for the worker. Those credentials need guarding: tool calls must run where they can reach neither them nor the cloud metadata server.